The build-guide skill of Anthropic's legal-clinic plugin calls the supervisor guide the dial that turns student-facing skills from "get the work done" into "teach the student to do the work." By the skill's account, every student-facing skill reads the guide before producing output. Intake asks the questions the supervisor wants asked. Drafting skills pick a pedagogy posture (assist, guide or teach). Review gates route the items the supervisor cares about to the supervisor, and cross-plugin checks wrap skills from other plugins in a supervision layer.